Kenji inherited a log file full of identifiers from a previous administrator. Some start with one word and some with another, and he needs to pick out the ones that refer to invitations to the organization.

The example response of Get Invite, the Claude API's beta organization endpoint `GET /v1/organizations/invites/{invite_id}`, gives him two markers. The invite's `id` carries the `invite_` prefix, and the object's `type` is `"invite"`:

```json
{
  "id": "invite_015gWxCN9Hfg2QhZwTK7Mdeu",
  "type": "invite"
}
```

This excerpt shows two of the response's fields. Kenji can search his log for strings beginning with `invite_`, pass one as the `invite_id` path parameter, and check that the returned object has `type` set to `"invite"`.